**How many quizzes are in Claude Code 101?**

*I assumed that Claude Academy's Claude Code 101 has a test after each group of lessons, so I'm budgeting time for four of them. How long does each take, and is there anything to show for it at the end?*

Plan for one quiz rather than four. Claude Code 101 has a single course quiz, labeled "Quiz 1 of 1", and Claude Academy lists it at 3 minutes. It sits at the end of the course, right after "Hooks", the last lesson in the "Customizing Claude Code" part. As for something to show, the item that follows the quiz is a completion badge, the final entry in the course outline.